# The life of one memory note in a Claude Fable 5 project

A team uses Claude Fable 5 for recurring work on a reporting service and gives it a `lessons/` folder of Markdown files. The model performs particularly well when it can record lessons from earlier runs and refer back to them.

**Seeding.** The folder starts empty, so the team fills it from history:

```text
Reflect on the previous sessions we've had together. Use subagents to identify core themes and lessons, and store them in lessons/. Make sure you know to reference lessons/ for future use.
```

**Writing.** The memory prompt asks for one lesson per file with a one-line summary on top. One note begins, "Weekly reports lead with totals," and explains that readers had trouble finding them. Corrections like this and confirmed approaches are both recorded, each with the reason it mattered. The service's directory layout gets no note, because the prompt excludes what the repo or chat history already holds.

**Use.** A later request states its intent: "I'm working on the quarterly report for the sales leads. They need figures they can present. With that in mind: build the summary page." Naming the larger task, the audience and what the output enables tends to improve results from Claude Fable 5, which can connect the task to relevant information instead of inferring intent. The benefit is especially relevant to long-running agents that draw on multiple workstreams.

**Revision.** The totals rule turns out to cover quarterly reports too. The prompt directs the model to update the existing note and not create a duplicate.

**Removal.** A different note blamed slow exports on the wrong cause. Under the same prompt, notes that prove wrong are deleted.